**Q: If I launch Claude Code on Google Cloud's Agent Platform with `--model claude-opus-4-8`, does that count as pinning? What about `--model opus`?**

The first counts for that session, and the second doesn't. When you start Claude Code on Agent Platform (formerly Vertex AI) on a specific Sonnet or Opus version, it pins the matching alias to that version for the session. An alias is a short name such as `opus` or `sonnet`.

```bash
claude --model claude-opus-4-8
```

Claude Code also skips the startup check for the default model that your choice replaces. An alias you had already pinned keeps its version. Starting on an alias such as `opus`, or on a model ID that Claude Code doesn't recognize, does not act as a pin.